A page size between 1 and 100, defaulting to 20, and an opaque cursor copied from a previous response's `next_page` are defined as options when listing the workspaces where a federation rule is enabled. The page size goes in the `limit` query parameter and the cursor in `page`. Sending them to the Claude API's beta List Federation Rule Workspaces endpoint (`GET /v1/organizations/federation_rules/{federation_rule_id}/workspaces`) alters nothing, since it always returns the complete set of enablements.